Estimating what a company pays to borrow can start from its credit rating where one is available, from the yield its bonds currently trade at, or from the ratio of interest expense to total debt in its financial statements. Multiplying that pre-tax figure by one minus the tax rate gives the after-tax cost of debt, the version used in WACC (weighted average cost of capital). Claude follows this procedure in step 6 of the dcf-model skill, a discounted cash flow skill in the model-builder plugin of anthropics/financial-services.